# Decision guide: ERP rules for a by_asset organization on Tres Finance

When an organization's cost basis mode on Tres Finance is by_asset, inventory is tracked by asset class. The `tres-erp-rule-suggestions` skill in the TRES Finance plugin directs Claude through these decisions.

**Does the chart of accounts have per-asset inventory accounts?**
- If it does, write inventory rules on `asset_class`, with no wallet conditions.
- If it has only a generic account, such as "Inventory Asset", the skill tells Claude to flag this to the user and recommend creating per-asset inventory accounts for significant assets. Silently mapping everything to a single catch-all is ruled out.

**Is the asset class significant?**
- A significant one receives a rule of its own, for example `asset_class=Ether → inventory_account=<ETH account>`.
- A low-volume asset needs no rule, because the DEFAULT rule sets `inventory_account=<generic account>` as the fallback.

**How should fee and gain/loss rules be conditioned?**
Three options exist in by_asset mode: global rules with no conditions, per-asset rules, and per-wallet-group rules. The choice depends on the structure of the chart of accounts, and Claude is told to ask the user. The by_wallet mode differs here, since its rules are typically per-wallet, with a `wallet` condition setting `fee_account`, `gain_account` and `loss_account`.

**Do the transactions include LENDING LOCKUP/RETURN tags?**
If so, they should go to a dedicated "Staked Asset" clearing account, kept apart from the one used for SWAP/BRIDGE. The skill's reason is that this separation gives visibility into assets deployed in lending protocols.